**Will a nightly cleanup job run up my bill?**

*I want a cron job that lists everything in the Claude Files API, checks each file's metadata and deletes stale ones. I assume each call is metered like a Messages call.*

Those calls aren't billed. All five Files API operations are free: uploading, downloading, listing, getting metadata and deleting. Your cleanup job uses three of them and costs nothing.

Charges appear when a file's content is used in a Messages request, where it is priced as input tokens. Two cautions for the job itself: file-related calls are limited to approximately 500 requests per minute, and a deleted file cannot be recovered.